**What's the reliable way to confirm an agent's push landed?**

I'm writing a short checklist for teammates who run self-hosted Claude Managed Agents sessions, and my draft says "look for the push in the server log."

**Answer:** Change that item to "check the branch on the Git host." Treat the agent's work as saved only once you've looked at the branch there. The server does write a `git push ref` log line with an `outcome` field, but it can show `ok` for a push that the host rejected. So if the agent was told to push to `agent/fix-tests`, open that branch on GitHub or whichever host you use and confirm the changes are present before marking the task complete.